# Memo: why our fast mode spreadsheet may not match actual spend

**To:** Finance operations
**From:** Platform engineering
**Subject:** Reconciling Claude fast mode costs

Our repository assistant calls Claude Opus 5.5 through the Claude API's Messages API with `speed: "fast"`. That setting enables fast mode, which raises output tokens per second at a premium price. Here are answers to the four points you raised.

**The base rate.** Opus 5.5 fast mode is $8 USD per million input tokens and $40 USD per million output tokens. Claude Opus 5.6 carries identical figures. The $10 and $50 row in your sheet belongs to Claude Opus 5, whose fast mode is a research preview and costs more. None of these figures govern Claude Models on Google Cloud (Google managed), where Google Cloud decides fast mode prices.

**The very large requests.** They need no exception. Fast mode pricing multiplies standard rates over the entire context window, and that includes calls with more than 200k input tokens. At the listed Opus 5.5 rates, 220,000 input tokens and 5,000 output tokens come to $1.76 plus $0.20, or $1.96.

**The adjustments your formula lacks.** The listed price is a starting point. Prompt caching multipliers and the data residency multiplier are applied on top of fast mode prices, so tokens times list price can differ from the final charge.

**Which calls were fast.** Each response states its speed in `usage.speed`, either `"fast"` or `"standard"`, and our Python service reads it as `response.usage.speed`. For organization-wide fast mode usage and cost, use the Usage and Cost Analytics API.